**Q: The SEP promoting our MCP extension to Core just went Final. We archive the extension today, right?**

Not yet. SEP-3392, the Model Context Protocol's Extension Lifecycle process (created 2026-09-25), separates the two events. At Final, the specification text lands in the core draft, but the extension keeps its current stage until R, the core protocol revision that contains the feature, is released as Current.

Only then does it move to `specification/archived/<name>`, with a notice at the top pointing to the core specification section and to the SEP. The archived copy keeps the extension's final revision, which remains the definition for protocol revisions earlier than R. From that point, every change to the feature is a core specification change. Other extensions in the same repository are not affected.